Dmitri manages service contracts and tracks days until renewal across thousands of rows. Each row calls TODAY on its own, and a dashboard pulls figures through OFFSET and INDIRECT. The workbook feels sluggish whenever Claude for M365 works in it.

Some formulas make Excel recalculate far more cells than others, so Dmitri should ask Claude for M365 for two changes. First, place TODAY in a single cell and have every renewal row refer to that cell. Second, swap OFFSET and INDIRECT for direct cell references, because those two functions recalculate at each recalculation. Both changes lighten the formulas, which shortens the time Office needs for each step that Claude sends to Excel.